Dmitri logs his agent's replies to a table, one row per assistant message. A single reply that said "I'll check that file" and then read the file turned into two rows, and his report now counts it twice.

This is how the Claude Agent SDK delivers replies. Claude Code emits an `AssistantMessage` each time a non-empty content block completes, so a response made of one text block and one tool call produces two `AssistantMessage` objects. Each holds only its own block: the first has the text, the second has the tool call.

The two objects share a message ID, which lets Dmitri group them back into one response. The path to it depends on the SDK language:

```typescript
const id = message.message.id; // TypeScript
```

```python
msg_id = message.message_id  # Python
```

Grouping his rows by that ID gives one entry per response.